# Exercise: predicting which tools a regex search returns in the Claude API

Suppose a request to `claude-opus-5-6` enables the regex variant of the tool search tool (`tool_search_tool_regex_20251119`, available on Claude 4.5 and later models). The catalog holds four deferred tools, meaning tools that load only when a search finds them:

| Name | Description |
|---|---|
| `get_user_data` | Fetch a user profile |
| `get_weather_data` | Fetch current conditions |
| `run_sql` | Query the analytics database |
| `plan_trip` | Build an itinerary around the Weather |

With this variant, Claude supplies Python `re.search()` patterns of at most 200 characters instead of natural language, and matching disregards case. The search covers tool names, descriptions, argument names and argument descriptions, as the BM25 variant's search also does.

**Pattern `weather`.** It matches `get_weather_data` by name. It also matches `plan_trip` through the description, where the capital W makes no difference.

**Pattern `get_.*_data`.** Both `get_user_data` and `get_weather_data` match on their names.

**Pattern `database.*query|query.*database`.** The alternation accepts either word order. The description of `run_sql` puts "Query" first, so the second branch matches.

In the response, the search appears as the `input` of a `server_tool_use` block, Claude's call to the search tool:

```json
{
  "type": "server_tool_use",
  "id": "srvtoolu_01ABC123",
  "name": "tool_search_tool_regex",
  "input": { "pattern": "get_.*_data", "limit": 1 }
}
```

How many tools can come back here? At most one, although two match, because `limit` caps the results. The field is optional, accepts integers from 1 to 10,000 and defaults to 5. A BM25 search would carry `query` where this one carries `pattern`.